**Q: What are the keys inside the Replay Theater pane? And I can just click the buttons with my mouse too, can't I?**

Yes, mouse clicks on the Prev, Next and Close buttons work. For the keyboard, the pane of the Replay Theater mod for Claude Code uses these keys:

| Key | Does |
|---|---|
| `n` | Next step |
| `p` | Previous step |
| `c` or `Escape` | Close the pane |

Each step is one file edit from the turn being replayed. As you move with `n` and `p`, the strip of numbered cells highlights the current step and the header gives your position, for example "step 2 of 5".